A freelancer looks after a PHP forum for vintage camera collectors, where Claude suggests tags for new posts. Her deploy script refreshes dependencies on every run, so she assumes the forum will pick up Anthropic's new SDK release, and Claude API version `2026-10-21` with it, without further action.

The script runs only `composer update`, which stays within the version constraint the project already has. To upgrade the `anthropic-ai/sdk` package to version 1.0.0, she runs:

```bash
composer require "anthropic-ai/sdk"
```

Version 1.0.0 is the first PHP SDK release that uses `2026-10-21`, since an SDK's requests use the API version that was current when its major version came out. She releases the upgrade together with her fixes for the breaking changes and tests against `2026-10-21` first. Amazon Bedrock calls to Claude models numbered 4.6 or lower keep their current SDK version.